A subtitle-translation workbench on Claude Opus 5.5 has one patch ready for a history-editing bug and two more still to write. Its maintainer asks which measurement should judge today's patch.

The preserved-thinking migration for the Claude API, which stops edits to sent content from invalidating `thinking` blocks, uses two tools at different levels. The pair diff from `prefix_diff.py` judges one fix. It runs on the first-break pair, the two requests where a conversation first breaks, and prints a line per edit. The patch is right when its own line, say `system[0] changed at char 78`, disappears from that output.

The replay probe replays a slice of conversations and gives the end-to-end result. It is worth running only after every line on the pair is gone. Today she uses the pair diff, and the probe waits until the third patch lands.